**A colleague is listed but cannot use the plugin**

A Claude Enterprise member gave a group access to a plugin from their personal marketplace, the group appears in the Plugins API listing, and still nobody in it can use the plugin. Check the organization's claude.ai settings: a kind of sharing that is turned off grants nothing while it is off, though its entries remain listed with no indication of that state. Owners can grant access to everyone, a group, or named members, and only in claude.ai; the API cannot edit these grants. They are called shares.